A drop in spend or response time only counts if the Claude-powered app still does its job as well as before. A developer who is satisfied with the app's quality score but wants lower cost or latency can iterate toward that goal, checking against a fixed eval that quality has not slipped. The same loop also serves the usual goal of pushing the quality score up. Both directions belong to eval hill-climbing, started with `/claude-api hillclimb`.